**Incident review: the nightly export that ran until morning (Claude Managed Agents, Python)**

*What happened.* A nightly Python job copies the events of finished Claude Managed Agents sessions into a reporting database. One night it received response headers for its first request and then waited for hours. Its `requests` call had `timeout=(5, 60)`, and no exception was raised.

*First cause: the wrong URL.* A refactor had appended `/stream` to the path. The job was meant to call `GET /v1/sessions/{id}/events`, an ordinary paginated GET that answers immediately and does not long-poll. It called `GET /v1/sessions/{id}/events/stream`, a long-lived Server-Sent Events (SSE) connection for real-time delivery, which the server keeps open with periodic heartbeats.

*Second cause: a timeout that could not fire.* Timeouts in `requests` and `httpx` are per-chunk read timeouts, and each arriving byte resets them. The heartbeats kept resetting ours. A wedged chunked-encoding body or a misbehaving proxy could have blocked the call in the same way, and `httpx.Timeout(120)` would have been no better, because neither library includes a total wall-clock timeout.

*What cost us time.* We tuned client settings first. When the paginated call hangs after headers, client configuration is not the problem. The likely explanations are an accidental call to the stream URL or a server-side stall, and a stall should be reported.

*Actions.*
- The job now uses the SDK's `client.beta.sessions.events.list()`. It and its SSE counterpart, `client.beta.sessions.events.stream()`, handle timeout and retry sanely.
- Any loop that stays on raw HTTP must enforce its own deadline: record `time.monotonic()` at the loop level and break or cancel a request that overruns, using a watchdog thread or `asyncio.wait_for()` around async httpx.